The Python method `client.beta.environments.create` defines a sandbox configuration, called an environment, for Claude Managed Agents (beta). Setting `"type": "cloud"` inside `config` makes it a cloud environment, and the same `config` can carry `packages` and `networking`. Give `name` a unique, descriptive value so that environments are easy to distinguish. Teams that want sandboxes on their own infrastructure use self-hosted sandboxes instead of `type: cloud`.

```python
environment = client.beta.environments.create(
    name="python-dev",
    config={
        "type": "cloud",
        "networking": {"type": "limited", "allow_package_managers": True},
    },
)

print(f"Environment ID: {environment.id}")
```